Whether a tool has to be installed on an agency device depends on where Claude Desktop for Claude for Government executes the command. The app has its own virtual machine, with Python included, and that is where commands from Cowork and from Advanced file analysis in Chat are run. Commands that rely on the device's locally installed software come from Code, so any device used for Code needs the programs that the users' work calls for.